**Recurring work while the laptop is shut**

Tomás maintains a small open-source library in his evenings. He wants Claude Code to go through new bug reports regularly, and his workaround so far has been leaving his laptop open overnight on the kitchen table.

The feature for work that should happen while a laptop is closed is a cloud scheduled task, which runs on a timer. Tomás sets one up with the `/schedule` command in the Claude Code CLI. It needs a claude.ai login rather than an API key, so an API key alone won't get him there.

Two precautions come before he walks away. He protects `main` with a GitHub branch rule that the task can't bypass, and he does so before leaving the task running. He also watches the first few runs of the new task before trusting it unattended.